`client.messages.stream(*args)` is the streaming method on the Messages resource of the Anthropic Python SDK, where `client` is the SDK client object. Its return value is a stream manager: either `MessageStreamManager[MessageStream]` or `MessageStreamManager[MessageStreamT]`. That differs from `client.messages.create(**params)`, whose return type is `Message`.

```python
manager = client.messages.stream(*args)
# -> MessageStreamManager[MessageStream] | MessageStreamManager[MessageStreamT]
```